Destructive changes, batch operations and other high-stakes work need more protection in an Agent Skill than routine steps do. Before sharing a Skill for Claude, its author can sort the risky parts by asking two questions: which operations are critical, and which tasks are quality-critical? The checklist for effective Skills pairs each answer with a safeguard. For operations in the first group, the Skill should include validation or verification steps. For tasks in the second group, it should include feedback loops.